**Q: How do I propose a change to the MCP spec?**

Submit a Specification Enhancement Proposal (SEP). Proposed changes to the Model Context Protocol (MCP) specification must be submitted as SEPs, so this route is a requirement and not merely a preference.

SEPs serve three purposes in the project. They are the primary mechanism for proposing major new features, for collecting community input, and for documenting design decisions. They are also one of the deliverables that MCP Working Groups, the groups that develop concrete solutions, can produce.

Before you write one, read the MCP SEP Guidelines. They describe the complete SEP process, the format requirements that a proposal has to follow, and the status workflow that it moves through.